The rollback edit for Claude Sonnet 4.6 or Claude Opus 4.6 swaps `thinking={"type": "adaptive"}` for the earlier extended thinking budget. After the edit, a Python SDK call to the Claude API looks like this:

```python
client = anthropic.Anthropic()

response = client.messages.create(
    model="claude-opus-4-6",
    max_tokens=16000,
    thinking={"type": "enabled", "budget_tokens": 10000},
    messages=[{"role": "user", "content": prompt}],
)
```

Here `budget_tokens` fixes the thinking budget at 10000, alongside a `max_tokens` of 16000. Apply the edit between turns and expect the next request to miss the prompt cache. Extended thinking is deprecated on both models, and Claude 4.7 and later models return a 400 error for this `thinking` value.